A graduate student named Wen inherited a simulation codebase from someone who left the lab. One function has a misleading name and appears in an unknown number of scripts. Wen's plan so far is to open every file, look for the name, and change each occurrence by hand.

Claude Code can take this on because it works with project files itself. Its file operation tools do three things: search the files in a project, read them, and edit them. Wen runs `claude` in the terminal and describes the goal, for example "find everywhere this function is used and rename it." Searching locates the occurrences, reading shows the surrounding code, and editing makes the change in the files. Wen doesn't need to paste scripts into a chat or copy the revised text back out.